**Open Claude Code sessions after a mobile block**

An open Claude Code session on some older Claude Mobile app versions can keep updating with no time limit after a block, whereas most open Claude Code and Cowork screens stop within an hour. Files and images already displayed in older Claude for iOS versions may remain openable. Artifacts and some other web content inside Claude for iOS may load when the chosen option is Block unmanaged apps. These gaps are current limitations of Mobile app restriction, a Team and Enterprise setting.